**`tool_reference_unresolved` (Claude Messages API)**

`tool_reference_unresolved` is an error code that the Claude Messages API returns with HTTP status 400. It means a tool change or an MCP (Model Context Protocol) tool listing references a tool or an MCP server that is not defined at that position in the conversation. The accompanying `details` object is `ToolReferenceUnresolvedErrorDetails`, which repeats the code:

```json
{"error_code": "tool_reference_unresolved"}
```